**Sorting leftovers by the harm they do**

A machine that once used `ant` with the Claude API carries old settings into Claude Models on Google Cloud (Anthropic managed), the offering where Anthropic operates the API and Google credentials authorize it. The leftovers fall into groups with different effects.

**Settings that win.** Each of these outranks the Google Cloud configuration, so each must go:

- Variables: `ANTHROPIC_API_KEY`, `ANTHROPIC_AUTH_TOKEN`, `ANTHROPIC_PROFILE`.
- Flags: `--profile`, `--api-key-stdin`, `--auth-token-stdin`.
- Anthropic's Workload Identity Federation variables: `ANTHROPIC_IDENTITY_TOKEN`, `ANTHROPIC_IDENTITY_TOKEN_FILE`, `ANTHROPIC_FEDERATION_RULE_ID`, `ANTHROPIC_SERVICE_ACCOUNT_ID` and `ANTHROPIC_ORGANIZATION_ID`.

The sign of trouble is `ant auth status` showing an active credential other than `Google Cloud`. Rerun it after each removal.

**Settings that get refused.** `ANTHROPIC_WORKSPACE_ID` and `--workspace-id` produce a header the platform doesn't accept.

**Settings that do nothing.** `ANTHROPIC_BASE_URL` and `--base-url` aren't used by `ant` here.

**A setting that redirects a token.** `ANTHROPIC_GOOGLE_CLOUD_BASE_URL`, or its flag `--google-cloud-base-url`, does replace the URL, and the Google token goes to the replacement. Unset the variable if it is left over from earlier work.

**A command that isn't available.** Scripts that call `ant beta:worker` can't be carried across, because the command isn't supported on this platform.

Cleaning helps only on a suitable version. Install the latest `ant`, 1.43.0 or later (`ant apply` has its own version requirement), because versions below 1.39.0 disregard the Google Cloud settings altogether and may send requests to the Claude API.